After a policy on Claude Platform on AWS closes all write routes under `/v1/sessions`, one way of stopping a session can persist. Closing the routes takes four IAM denies: `CreateSession` (`POST /v1/sessions`), `UpdateSession`, `ArchiveSession` (`POST /v1/sessions/{id}/archive`) and `DeleteSession` (`DELETE /v1/sessions/{id}`). Archive and delete both appear because sessions, unlike archive-only agents, support each. If the session runs in a self-hosted environment, it can nevertheless be stopped by a principal that has `ProcessEnvironmentWork`.